**Q: Hi! Our IT team works with Microsoft Entra, and I'd like to see when our tenant was connected to our Claude organization or disconnected from it. Where would that show up?**

Look in the Claude Compliance API activity feed. When a Microsoft Entra tenant is linked to the organization, the feed records `org_entra_tenant_linked`. When a tenant is unlinked from the organization, it records `org_entra_tenant_unlinked`. Filtering on both gives you the connection history:

```
GET /v1/compliance/activities?activity_types[]=org_entra_tenant_linked&activity_types[]=org_entra_tenant_unlinked
```

The response is paginated, so keep requesting pages until `has_more` is `false`.